**My log says `init completed successfully` after the domain fix. Do my other Compose hosts get the new certificate from that, or is there more work?**

There's more work. On a Claude Enterprise MCP tunnel running on Docker Compose with a server certificate that setup issues, three steps follow the setup run on the first host:

1. Apply the change on the first host.
2. On each host that you added from it, correct `.env`. If the tunnel ID is new, also store a connect token there.
3. Copy the new certificate to those added hosts, which applies the change on them.

Then test the tunnel with a tool call. For a research preview tunnel in claude.ai, these steps apply only on release 3.0.0 or later.